`track(event)` is the function in the Python reference custom tool loop for Claude Managed Agents that builds call state out of the session's own events. It skips events already seen and stores tool-use events in a `calls` dictionary by ID. Because the state comes from the session's events, the loop can reconnect after its stream drops or start again after the process stops.

```python
def track(event) -> None:
    if event.id in seen:
        return
    if event.processed_at:
        seen.add(event.id)
    elif event.type == "user.tool_confirmation":
        return  # only queued; the server can still drop it
    match event.type:
        case "agent.custom_tool_use" | "agent.tool_use" | "agent.mcp_tool_use":
            calls[event.id] = event
```